**My local MCP server keeps state between calls just fine. Doesn't that prove sessions worked?**

Check which transport it uses. SEP-2567, the Model Context Protocol proposal created on 2026-03-11, observed that servers appearing to use session state successfully were usually stdio servers. What kept their state alive was process lifetime: the data lasted as long as the server process kept running. That is a property of the transport, not something the protocol's session concept supplied. If your server runs over stdio, its good behavior most likely has the same explanation, and it says little about whether sessions were dependable in general. SEP-2567 argued they were not, since clients scoped them so inconsistently, and it removed them from MCP.